With no MCP sources connected there is nothing to search, so Claude is instructed to ask the user to connect at least one in their MCP settings. That check comes before any searching: Claude identifies connected tools from the available tool list, looking for categories written as placeholders (~~chat, ~~email, ~~cloud storage, ~~project tracker, ~~CRM, ~~knowledge base), though any other MCP-connected service also counts. This is the opening step of the `search` skill in Anthropic's enterprise-search plugin.